**We've tuned the `workflows` setting on our agent. If I send it as `{"type": "disabled"}`, do the fields I didn't mention carry over, since updates merge?**

They don't. Claude Managed Agents (beta) merges a `multiagent` update when the stored block and the update are both of type `multiagent_20261001`, but the merge does not reach inside a setting whose `type` changes. A setting sent with a new `type` replaces the stored setting, and the fields it omits take their defaults instead of their earlier values. In Python:

```python
updated_agent = client.beta.agents.update(
    agent.id,
    version=agent.version,
    multiagent={"type": "multiagent_20261001", "workflows": {"type": "disabled"}},
)
```

This call replaces the stored `workflows` setting. Because `subagents` is omitted from the update, it keeps its stored value.